The Transcript of a message is the fallback after a 404 error on reading that message in Enterprise Frontier Safeguards (EFS) on Claude Platform. The next step depends on who holds the bucket. A platform that holds the bucket itself looks there for the message's Transcript. Where the customer is the bucket's holder, the review falls to the customer.